Halfway through a tricky database migration, Priya typed `/clear` in Claude Code to tidy up, then realized the conversation held the reasoning behind a column change she still needed. Her first thought was to retype the whole explanation from memory.

The `/rewind` command is the better route. Claude Code 2.1.191 (June 24, 2026) added `/rewind` support for resuming a conversation from before `/clear` was run, so a clear no longer puts the earlier exchange beyond the command's reach.

Priya types this at the prompt:

```text
/rewind
```

She then resumes the conversation from before the clear and continues the migration with that discussion back in place. The capability needs version 2.1.191 or later, and `claude --version` prints the version that is installed.